When a self-hosted Claude Managed Agents worker (beta) is refused access to a memory store, check which credential it sent. Requests authenticated with `ANTHROPIC_ENVIRONMENT_KEY`, the key that covers the environment's work queue, are turned away by the memory store endpoints. The required credential is specific to the session and travels on the claimed work item. Look for the item's `secret` field, or `Secret` if the worker is written in C# or Go.